With `ExpiresInSeconds`, a Go upload to the Claude Files API receives an expiry that has two consequences. First, after the file expires, any Claude API message that references it fails. Second, the expiry is fixed at upload, so it cannot be pushed back later to keep such messages working. Expiry is also not a guaranteed-deletion control.

```go
// report is an open PDF
temporary, err := client.Files.Upload(ctx, anthropic.FileUploadParams{
    File:             anthropic.File(report, "report.pdf", "application/pdf"),
    ExpiresInSeconds: anthropic.Int(7200), // messages referencing it fail after 2 hours
})
```